**Q: Won't a stuck command just exit by itself eventually? I'd like to skip deadlines in my Claude bash tool code.**

Some never do, and one of those is enough to freeze the session for good. An application implementing the Claude API's bash tool (`bash_20250124`) keeps a single bash process alive across calls. A pipe to a live process never reports end-of-file, so the session prints a unique marker, called a sentinel line, after each command to show where the output stops. If a command never completes, say because it is waiting for input, its sentinel line never arrives and the session stays blocked forever. Give every command a deadline, and when it passes, stop the shell and everything the command started, then restart the session.